**The symbol `:"agent.message"` in Ruby event checks**

A symbol identifies a beta Managed Agents agent message event in v2 of the Claude Ruby SDK:

```ruby
# Before
event.type == Anthropic::Beta::Sessions::BetaManagedAgentsAgentMessageEvent::Type::AGENT_MESSAGE

# After
event.type == :"agent.message"
```

With API version `2026-10-21`, required fields that hold one value are declared as a constant, the way `Anthropic::TextBlockParam` already declared its `type`. Optional ones, including that of `Anthropic::Beta::BetaManagedAgentsGlobToolConfigParams`, are not converted. Another name removed by this change is `Anthropic::Beta::Sessions::BetaManagedAgentsTextBlock::Type::TEXT`.